**Q: What are my options for deleting Claude Tag data, biggest to smallest?**

Claude Tag, which runs Claude in Slack, has five controls:

1. **Disconnect a workspace or Enterprise Grid**, or uninstall the app from the workspace. This deletes all of that workspace's data, though on Enterprise Grid an uninstall doesn't always delete it.
2. **Remove a channel's scope**, its entry with its own instructions and access, if the channel page's menu lists the option. This deletes that channel's data recorded so far.
3. **Set a retention policy**, where your organization has the setting. This deletes inactive sessions.
4. **Delete memory files**, the notes Claude saves. This requires the Owner role.
5. **Delete a routine**, which is a scheduled or run-once task.